An advisor browsing his saved portfolios finds a new entry ending in a suffix he didn't type and wants to know where it came from. It came from Step 4b of the portfolio-rebalance-review skill in Claude for Financial Advisors, which compares current holdings with proposed ones. The platform's performance comparison reads saved portfolios, so the proposal has to exist as one. Claude is told to save it as a household under this name:

```
{Household Name} — Rebalance Review {YYYY-MM-DD} (Proposed)
```

It is built from the post-trade weights of Step 4's draft plan and carries forward the proxy and exclusion decisions the advisor already made. Accepting the comparison counts as the advisor's agreement to this save, because the offer at the close of Step 6 says that it saves one. Claude therefore doesn't ask again.